**How zero data retention appears on a Workspace (Anthropic Python SDK)**

Zero data retention received its own value on the Workspace resource in a December 2026 release of the Anthropic Python SDK. The addition shipped on 2026-12-18 as part of version 2.23.0. Anyone looking for where that retention case is expressed on a Workspace should look at the field named `safeguards_storage`, where the value introduced for it was `none`.